A startup sells a tool that answers questions about long appliance repair manuals. Its dashboard lumps every cache-related number into one "cached tokens" column, so nobody can tell whether a request reused a manual or stored it anew.

Claude API prompt caching reports those as two separate `usage` fields. Both concern tokens located before the cache breakpoint, which marks the end of the cacheable part of a prompt.

`cache_creation_input_tokens` counts writes: tokens being put into the cache right now as a new entry is created. `cache_read_input_tokens` counts reads: tokens that were cached already and were retrieved for this request.

The dashboard should give each its own column. A first question about an uncached dishwasher manual shows the manual's tokens as writes, provided the prompt meets the model's minimum cacheable length. A follow-up with a matching prefix within the entry's lifetime shows them as reads.